A couple of days plus testing was all it took to integrate Claude into the platform behind Zapia, BrainLogic's AI assistant for messaging apps in Latin America. The work was quick, needed minimal prompt engineering and yielded high-quality outputs. That account, including the remark "So it worked out of the box," appears in Anthropic's customer case study and comes from BrainLogic's Head of Engineering, Juan Olloniego.